Klaviyo is a plugin listed in the Claude marketplace on claude.com. Its tagline reads "Report, strategize & create with real-time Klaviyo data". The listing describes the plugin as a way to chat directly with Klaviyo, and it says that doing so lets users report, strategize and launch faster. An "Add to Claude" link on the listing page opens in a new tab.